Outbound access to `api.anthropic.com` over TCP port 443 is needed every time someone performs a run with a setup token in a Claude Enterprise MCP tunnel deployment. A team that removes this firewall rule after the initial deployment has to restore it for a later replacement of the certificate authority (CA). The part of the tunnel stack making that connection is the setup component, `setup`.